Earlier this morning, Lena sent a batch of new prospects to FINNY. She leads a sales team, her colleagues are asking whether the batch has gone through, and she wants to know how far along it is.

Lena has the FINNY connector added to Claude. It is a connector from the Claude marketplace that lets FINNY users handle their account by asking in plain language. Besides uploading prospects, it lets users follow the progress of their recent uploads to FINNY. She can simply ask Claude how her latest prospect upload is coming along and pass the answer on to her team. One of the tools the connector provides is named `get_upload_status`.